If you already know which websites or servers Claude's sandboxed shell commands need, Claude Code lets you allow them in advance. A plain name like `example.com` covers only that exact host, so subdomains such as `www.example.com` call for the wildcard form `*.example.com`. An allowed host can receive any data a command reads, which makes broad names such as `github.com` a poor choice. Put the names under `sandbox.network.allowedDomains` in `~/.claude/settings.json`:

```json
{"sandbox": {"network": {"allowedDomains": ["example.com", "*.example.com"]}}}
```